Nadia, a front-end developer, keeps a long accessibility checklist in a notes app and pastes it into Claude Code whenever she finishes a component. She would prefer a dedicated reviewer for this job, separate from the general bug hunt that `/code-review` performs.

Claude Code gives her two ways to build her own reviewer: write a reviewer subagent, or write a review skill. Her checklist would go into whichever one she writes. Editing the built-in command isn't an option, because `/code-review` is a bundled skill whose instructions are built into Claude Code, with no `SKILL.md` file on disk.

The name matters if she picks a skill. A project or personal skill named `code-review` replaces the `/code-review` command, so she chooses that name only when replacement is what she wants.